How does a monitoring tool that attaches to a long-running agent session learn what has already happened? Connecting to the live stream will not tell it. In Claude Managed Agents (beta), the SSE (Server-Sent Events) stream sends neither historical events nor the session's present state to a new connection, only events that occur from then on. The tool has to page through the session's full history, and the endpoint for that is the paginated events list, `GET /v1/sessions/{id}/events`.